**`uv --directory <folder> run <file>`**

`uv --directory <folder> run <file>` is the command form for starting a Python Model Context Protocol (MCP) server that is a `uv` project, so that it runs with its own dependencies. Passed to the TypeScript client from the "Build an MCP client" tutorial, it looks like this:

```bash
node build/index.js uv --directory /path/to/server run server.py
```

If the client has trouble with any server command, first run that command on its own to check that the server starts. Use absolute paths if relative paths aren't working.